**Do I need to run a test call every single time I apply a change to our Claude Enterprise MCP tunnel, even in the middle of a longer procedure like an upgrade?**

When the change stands alone, yes: after it is applied, test the tunnel with a tool call. That holds for Helm, Argo CD, `kubectl apply` and Docker Compose alike, and it comes after the rollout or log checks.

The exception is the case you describe. If you deployed the change as one step of another procedure, such as the upgrade to a new release, the instruction to test with a tool call right after the change doesn't apply. Return to the procedure that sent you and carry on with its steps.